**Why does my "subagent finished" handler fire before the subagent has done anything?**

*I trigger it on `agent.thread_message_received`. It seemed fine on the session stream, then broke when I reused it on a child thread's stream in Claude Managed Agents.*

The handler assumes that direction is measured from the coordinator, and it isn't. In Managed Agents (beta), "sent" and "received" are relative to the thread whose stream carries the event. A single delegated task appears as `agent.thread_message_sent` on the primary (session-level) stream and as `agent.thread_message_received` on the child's own stream.

On the child stream, then, your handler fired when the task arrived, not when work ended. Reading `agent.thread_message_received` as "a subagent finished" is wrong there. Make the handler aware of which thread's stream it is reading before it interprets either event.